A developer at a bicycle-sharing startup wants the "Fleet analyst" agent to split its work among copies of itself, one per city. Her first plan is to create a duplicate agent and call it "self", plus a second duplicate also named "Fleet analyst".

Both names break the roster rules of Claude Managed Agents multiagent sessions (beta). The roster is the coordinator's list of agents it can spawn. Names must be unique across it, and no agent should be named `self`. A copy of the coordinator comes from the entry `{"type": "self"}`, which is listed under the coordinator's own name, here "Fleet analyst". In Python, the field on `agents.create()` looks like this:

```python
multiagent={
    "type": "multiagent_20261001",
    "subagents": {"type": "enabled", "predefined_agents": [{"type": "self"}]},
    "workflows": {"type": "enabled"},
}
```

A roster takes at most one `self` entry, and the coordinator can spawn it many times.